**Q: What are the skills in commerce-builder called?**

The commerce-builder plugin for Claude Code, in Anthropic's anthropics/commerce-agents repository, ships six skills:

- `commerce-architecture`
- `commerce-prompt-caching`
- `commerce-ui-tools`
- `commerce-trust-safety`
- `commerce-evals`
- `commerce-merchant-operations`

Each skill holds rules for one area of building a shopping agent or a merchant agent on the repository's packages, and each loads when a conversation matches its description. They sit alongside the plugin's four commands, which scaffold an agent, add a flow, author evals, and review an existing agent.